# Worked example: a one-time redemption tool on an MCP server

Suppose an MCP server on the 2026-07-28 specification offers a tool that redeems a voucher, and each voucher is valid once. The server wants the user's confirmation first, so it uses Multi Round-Trip Requests (MRTR): it answers `tools/call` with an `InputRequiredResult` containing an `ElicitRequest` and a `requestState` string naming the voucher. This presumes the client has declared `elicitation` support.

**Protecting the state.** The string decides which voucher gets redeemed, so it influences business logic. It also returns through the client, which means the server MUST regard it as attacker-controlled. Integrity protection such as HMAC or AEAD is therefore mandatory here, and state that fails verification MUST be rejected. The exception, for cases where tampering can only make the request fail, does not fit this tool.

**Narrowing replay.** Inside the protected payload the server follows the recommendation to record the authenticated principal, a short expiry, and an identifier for the originating request (`tools/call` with a digest of the salient parameters). On retry it turns away another principal, lapsed state, or a mismatched request.

**Enforcing single use.** None of those checks stops the right user from sending the same valid retry twice within the expiry. Because this state must be consumed at most once, the server MUST enforce that itself, for instance by recording the redemption on its side.

**Handling silence or partial answers.** The server redeems nothing on the first call, since it MUST NOT assume the client will fulfill the `inputRequests` or ever retry. If a retry arrives without the confirmation, the server MAY return an `InputRequiredResult` again, and on further attempts, until it has the answer.